A machine shop estimator starts a run of forty bracket versions and has a meeting soon. If the screen stays blank, she cannot tell whether to wait or restart.

The design-space-explore skill in Anthropic's Claude for Manufacturing plugin addresses this by telling Claude to report progress as a batch of CAD variants runs, instead of returning nothing until the whole batch completes. Applying and verifying a parameter set is not instant, and a batch of even a few dozen variants can run for minutes. Without progress reports, a stalled CAD connection and a slow but working one look identical from the outside.

The skill also has Claude state what was created, with its document reference, as each variant completes. The estimator can then see from those reports whether the run is still advancing.